Unit tests for an image-scaling helper need trustworthy expected values. The developer, who builds a help desk tool that highlights buttons in customer screenshots and fields in scanned forms, calls a Claude model older than Claude 4.7.

Such models use Claude's standard image tier: a long edge of at most 1568 px and at most 1568 visual tokens, counted as `ceil(width / 28) * ceil(height / 28)`. Two cases make good tests:

| Input | Resized to | Common mistake |
|---|---|---|
| 1920x1080 screenshot | 1456x819 | 1568x882 |
| 1075x1520 scan | 924x1307 | no resize |

The size 1568x882 would cost 1792 tokens, which is too many, while 1456x819 costs 1560. The scan has both sides under 1568 px, yet it costs 2145 tokens and is therefore resized. A helper that looks only at the edge limit fails both tests.